**Q: New to this. Which Visual Studio project type do I pick to build the bridge between my C# app and a native C++ SDK like Zoom's?**

Choose New Project in Visual Studio and pick "CLR Class Library (.NET Framework)". That is the first setup step for a C++/CLI wrapper, the bridge you're describing, in the Zoom plugin's UI Integration Guide for Zoom Video SDK Windows. The guide also offers a second route: if you already have a C++ project, add `/clr` to it. That switch is the value of the Common Language Runtime Support setting in the project's properties.